**How do I tell a Claude Enterprise MCP tunnel about `proxy.example.corp`? All of our egress has to pass through it, and I'm deploying with Docker Compose.**

Put the forward proxy's address in the `HTTPS_PROXY` environment variable. Two parts of the tunnel stack need it: the tunnel client (`tunnel-client`) and the setup component (`setup`). Write the address with `http://` at the start, and don't set `HTTP_PROXY`. In `docker-compose.yaml`, the line goes under `environment` for each of those two services:

```yaml
environment:
  HTTPS_PROXY: http://proxy.example.corp:3128
```

If you deleted the `setup` service because you use your own server certificate, only `tunnel-client` gets the line. A network with no forward proxy doesn't need the variable.